**Q: We're a Google Cloud shop but we use Microsoft Office. How would the Claude add-ins sign in to Vertex AI, and what do I set up in GCP?**

Use the Vertex AI direct connection path. On this path, Claude's Office add-in authenticates through Google OAuth and then calls Google Cloud Vertex AI directly.

Two pieces are needed on the Google side. The first is a Google Cloud project that has the Vertex AI API enabled and has Claude model access. The second is a Google OAuth client configured with the add-in's redirect URI.

The Google sign-in does not remove the Microsoft requirements. Like every third-party path for Claude for M365, Vertex AI direct still needs Microsoft 365 with Entra ID for admin consent and token issuance.